**Q: We hire fairly often. Is our Team plan's API credit locked to the headcount we had when we first claimed it?**

It isn't locked. The pooled monthly API credit on a Team plan is worked out from the seats on the plan every time credits are deposited into your linked Claude Console organization. Standard seats count for $20 each and Premium seats for $100 each, up to a cap of $500 a month.

Take a team of three Standard and two Premium seats: $60 plus $200 comes to $260 a month. If that team adds a third Premium seat, the next cycle's deposit rises to $360. The new seat shows up in the following cycle's credits, since the count is taken at deposit time.